**Version and beta values for deployment updates on AWS and Google Cloud**

The values `2026-10-21` and `managed-agents-2026-04-01` both appear when a Managed Agents deployment is updated through Claude Platform on AWS or through Google Cloud (Anthropic managed), and they belong to different headers. The plain date is the API version, and the string with the `managed-agents-` prefix is the beta identifier. A third value, `application/json`, declares the body format. Both cloud examples of the beta Update Deployment endpoint send them like this:

```bash
-H 'anthropic-beta: managed-agents-2026-04-01' \
-H 'anthropic-version: 2026-10-21' \
-H 'Content-Type: application/json'
```